The team behind a podcast app wants an agent to draft a digest of new episodes every morning. Their company runs on Google Cloud, and before planning the work the lead developer asks whether recurring agent runs exist there and how mature they are.

The feature that fits is scheduled deployments in Claude Managed Agents, which let an agent start its own sessions on a cron schedule. Scheduled deployments are in beta, and their beta header is `managed-agents-2026-04-01`. They are offered on three platforms, in beta on each:

- Claude API
- Claude Platform on AWS
- Claude Models on Google Cloud (Anthropic managed)

The podcast team can therefore use Claude Models on Google Cloud (Anthropic managed) for the morning digest. A sister team calling the Claude API directly, or one on Claude Platform on AWS, would find the same beta status.